# Reference card: two egress keys in the MCP tunnel Helm chart

The Helm chart for a Claude Enterprise MCP tunnel has an egress policy, configured in `values.yaml`. Two of its keys matter when a stack that is already running moves behind your network's HTTP forward proxy.

| Key | State before finishing | What finishing does |
| --- | --- | --- |
| `networkPolicy.egress.anthropic` | The pods still have a direct route to Anthropic | Receives the forward proxy's IP ranges and port |
| `networkPolicy.egress.mcpServers` | Holds a temporary entry for the forward proxy | Loses that entry only; all others remain |

**Who needs this card.** It covers a running Helm stack where you added the forward proxy under `mcpServers`. For such a stack, finishing the egress policy is a second change, made after the one that introduced the forward proxy.

**Effect.** The second change takes away the pods' direct route to Anthropic.

**Precondition.** Because of that effect, touch neither key until the tunnel client's `doctor` check has shown that each pod uses the forward proxy. The tunnel client is the stack component that connects to Anthropic. Its check passes when both `relay.anthropic.com` hostnames have a `path` line that names the forward proxy and an `auth` line that starts with `OK`.

**Sequence, once the precondition holds:**

1. Point the Anthropic rule at the forward proxy by setting its IP ranges and port in `networkPolicy.egress.anthropic`.
2. Delete the forward proxy from `networkPolicy.egress.mcpServers`, leaving the rest of the list as it is.
3. Apply the change to the running tunnel stack.